**Reply to a teammate: "Why didn't our overnight agent sessions get the batch discount?"**

Hi Tomas,

The charges are correct. Claude Managed Agents sessions are stateful and interactive, and they have no batch mode, so the Batch API discount cannot apply to them whatever hour they run. That discount belongs to the Messages API side.

Most other pricing rules do carry into a session. Tokens are billed at the model's standard rates. Prompt caching multipliers work identically, with a cache read price that varies from model to model. Web search costs $10 USD per 1,000 searches. Fast mode premium pricing and the data residency multiplier also apply when the agent is configured for them.

You asked whether another cloud would be cheaper. Partner-operated cloud platforms don't offer Claude Managed Agents, and Amazon Bedrock is the only exception. There AWS bills the sessions and Anthropic's listed Managed Agents rates don't apply, so we can't compare using our current numbers.

Here is what I would try, following the four usual cost strategies for agents built with Claude:

1. Move the product-description rewrites, which nobody needs until morning, out of sessions and into the Batch API. It is the cost-saving route for tasks that are not time-sensitive.
2. Cache the style guide that every session repeats as context.
3. Check that the model is appropriate for the job.
4. Track token consumption to find the next saving.

If our volume grows a lot, Anthropic's enterprise sales team handles custom pricing for high-volume agent applications.